A home-brewing app's troubleshooting agent diagnoses off flavors by itself and only now and then consults a second model partway through a turn. It has no helpers. Under the older `coordinator` type in Claude Managed Agents (beta), that second model, the advisor, was the only entry in the `agents` list, and the developer wants the newer format without changing how the agent works.

For an agent like this, the migration to `multiagent_20261001` enables the `advisor` member and disables both `subagents` and `workflows`, because the agent does its own work. The Python value to send in one `agents.update()`, where `advisor_model` is the model from the old entry:

```python
multiagent = {
    "type": "multiagent_20261001",
    "advisor": {"type": "enabled", "model": advisor_model},
    "subagents": {"type": "disabled"},
    "workflows": {"type": "disabled"},
}
```

Both disabled members must be written out, since a type change gives omitted members their defaults. Advisor models are not available on Amazon Bedrock.